`language` and `debug` are the two display options of `client.init()` in Zoom Meeting SDK Web Component View. The first is a string that sets the UI language and defaults to `'en-US'`. The second is a boolean that enables debug logging and defaults to `false`. The initialization example in the partner-built Zoom plugin's Component View skill sets both of them.

```javascript
await client.init({
  zoomAppRoot: meetingSDKElement,
  language: 'en-US',
  debug: true,
});
```